**Unicode hostnames are fine in Claude's web tool filters, last I checked. Same for agents?**

No, that only holds for the Messages API, which accepts Unicode entries in its `web_search` and `web_fetch` domain filters while recommending against them. Claude Managed Agents (beta, header `managed-agents-2026-04-01`) is stricter: every domain in `allowed_domains` or `blocked_domains` must be ASCII, made of letters, digits, hyphens, underscores, and dots. For an internationalized domain name, enter the Punycode form, which begins with `xn--`. A non-ASCII entry breaks a format rule, so the API rejects it with a 400 `invalid_request_error` when you create or update the agent, or a session that supplies `tools`. The message names the list and the zero-based position of the offending domain.